Production deployments of cobrowsing must run over HTTPS, and the single exception for HTTP covers work on a loopback host or in local development. A developer testing locally can therefore use HTTP, but a live customer-facing site cannot. That requirement applies to the Zoom Cobrowse SDK and appears in the get-started guide that ships with the Zoom plugin in anthropics/knowledge-work-plugins.